**Q: Do I have to switch on thinking when I use Claude Opus 5.6? What about Fable and Mythos?**

You don't have to switch it on. Adaptive thinking, Claude's thinking feature on these models, is always on for Claude Opus 5.6 (`claude-opus-5-6`), Claude Fable 5.2 (`claude-fable-5-2`), and Claude Mythos 5.2 (`claude-mythos-5-2`). These are the three models that suit a capability-first approach, where you start with a highly capable model and optimize for efficiency later. If you move from Claude Opus 5.6 to Claude Fable 5.2, adaptive thinking is on before and after the move.